A developer may want a single Claude Managed Agents (beta) session to use a different model, system prompt or tool set than its agent defines. Adding `model`, `system` or `tools` at the top level of the `sessions.create()` call is a mistake. Those settings are defined on the agent through `agents.create()`. Per-session changes to them go through a distinct feature: overriding the agent configuration for a session.